# Long context, recall, and compaction in Claude Opus 4.6

A context window sets how many tokens a model can take in at once, but capacity alone does not make it useful. When Anthropic announced general availability of 1M context for Claude Opus 4.6 and Sonnet 4.6, it argued that a million tokens matter only if the model can recall the right details and reason across them. As evidence, it reported that Opus 4.6 scored 78.3% on the MRCR v2 evaluation, which it described as the highest among frontier models at that context length.

Anthropic drew a practical conclusion from the result. A whole codebase, thousands of pages of contracts, or the complete trace of a long-running agent (its tool calls, observations, and intermediate reasoning) can be loaded and used directly. The company said that long-context work had previously required engineering effort, lossy summarization, and context clearing, and that these are no longer needed.

Customers quoted by Anthropic described the older problem in terms of compaction, the shrinking of accumulated context to make room. One said Claude Code can burn 100K+ tokens searching Datadog, Braintrust, databases, and source code: "Then compaction kicks in. Details vanish. You're debugging in circles." With 1M context, that customer searches, re-searches, aggregates edge cases, and proposes fixes in a single window.

A second customer put a number on the change. Before Opus 4.6's 1M window, it had to compact as soon as users loaded large PDFs, datasets, or images. Afterward it reported a 15% decrease in compaction events.